**`/employment-legal:customize`**

`customize` is a skill in the employment-legal (Employment Counsel) plugin, part of Anthropic's GitHub repository anthropics/claude-for-legal. It changes one thing in a user's employment practice profile, the plugin's saved configuration, without repeating the whole cold-start interview and without hand-editing YAML. An optional argument names a profile section or describes the change. Trigger phrases in its description include "change my [thing]", "add a jurisdiction", "update my profile", "edit my config" and "customize".

```
/employment-legal:customize
```